The history of Mei's open-source weather widget is tidy: short, lowercase summaries that all read alike. At the end of a long evening with Claude Code she is tempted to type "fix stuff" and go to bed.

Claude Code can write the message for her. In the Commit step of the Explore, Plan, Code, and Commit workflow, the user gets Claude to generate a commit message in their own style.

This comes at the end of the step. Mei tests the changes herself, then runs a subagent code reviewer, a separate agent that looks at the work without the bias the main agent might have from the session. After that review she asks Claude for a commit message in her short, lowercase style, pushes the code, and starts the workflow again for her next feature.